The design sketch for a tide-chart app's coding agent shows a cheaper model doing the work and a stronger one reviewing every hard decision. On Claude Platform, the advisor tool provides that shape: the working model, here Claude Sonnet 5.5, can consult a second model, Claude Opus 5.5. Having the tool available does not mean that a consult happens.

Anthropic checked this on September 24, 2026, with one attempt on each of 20 SWE-bench Pro problems. At `high`, its default effort (the cost-for-intelligence setting), Claude Sonnet 5.5 never consulted the advisor. At `xhigh` it did so on just 3 or 4 problems, and each time on its attempts with the most turns.

The sketch's "every hard decision" is therefore an assumption to test. The developer should count consults on the app's own tasks before relying on the pairing.